`org_hipaa_claude_code_cowork_restrictions_deferred` is an activity type returned by the Compliance API activity feed, `GET /v1/compliance/activities`. It records that, when the HIPAA configuration for Claude Code (local mode) and Cowork (local mode) launched, that configuration was left off for the organization. The state is not temporary on its own: the configuration stays off until it is applied. The activity carries an `actor` plus the optional fields `type`, `id`, `created_at`, `organization_id` and `organization_uuid`, and it has no fields specific to its type.